During a lunchtime talk about his board-game rules agent, Dmitri explains that it will soon recall each gaming group's house rules from one week to the next. A curious colleague asks whether that recall component has a different HIPAA status from the rest of the agent stack, since it is a distinct piece with its own API calls.

It does not. The component is a memory store, the beta feature of Claude Managed Agents that lets an agent carry information across sessions. Managed Agents is not eligible for HIPAA, the US health-information law, and that status applies to all Managed Agents sub-features. Memory stores are one of those sub-features, so they are not HIPAA eligible either.

Dmitri can give the neighboring answer too: memory stores are also not eligible for zero data retention (ZDR), except for self-hosted Managed Agents under Legacy ZDR.